**What should I include when asking Claude to build a skill for me?**

Three things: the format, the tone and one good example. A Claude Skill packages your way of doing a task, and when Claude creates it for you, your description does most of the work.

- **Name the format.** State the shape of the output, such as three sections with at most three bullets each.
- **Set the tone.** Say who the output is for and how it should read.
- **Paste one good example.** Use a real output that you were happy with.

All three fit in a single message, and Claude then builds and structures them into a properly formatted skill file.